**Fixing an `off` result by removing a variable**

The `auto mode server check` line in a Claude Code self-hosted runner's log reports whether auto mode's server-side review reached a session. Some `off` results are fixed by removing a variable, such as `CLAUDE_CODE_AUTO_MODE_SERVER` or `CLAUDE_CODE_DISABLE_EXPERIMENTAL_BETAS`. Make the removal on the test runner first, restart that runner, and test again in a new session. Self-hosted environments are in public beta on Team and Enterprise plans. The check needs v2.1.341 or later on the runner and in the session, and its wording can change in any release.